# Questions and Answers: `zoom-meeting-sdk-ios`

**What is this skill, and where is it kept?**
It is one of the skills in the Zoom plugin, a partner-built Claude plugin published in the anthropics/knowledge-work-plugins repository on GitHub. Its definition is the file `partner-built/zoom-plugin/skills/meeting-sdk/ios/SKILL.md`, which says to use the skill "when building iOS apps with embedded Zoom meeting capabilities." The SDK in question is the Zoom Meeting SDK for native iOS apps.

**Is it marked as a skill that users invoke?**
No. The metadata at the top of the file contains the line `user-invocable: false`.

**Which trigger phrases does it list?**
Under `triggers`, the metadata gives "meeting sdk ios", "zoom ios sdk" and "mobilertc ios". It continues with the interface phrases "ios default ui" and "ios custom ui", and it ends with "join meeting ios" and "start meeting ios".

**Where does it point for joining or starting a meeting?**
The skill links to an example of the join/start pattern at `examples/join-start-pattern.md`. Background reading sits in `concepts/lifecycle-workflow.md` and `concepts/architecture.md`.

**What does it offer when something goes wrong?**
Two linked files address that case. `RUNBOOK.md` is a checklist for preflight and debugging, described as a 5-minute one. Common problems have their own file, `troubleshooting/common-issues.md`.

**Are configuration and version questions covered?**
Both have a linked reference file. Environment variables are the subject of `references/environment-variables.md`, while `references/versioning-and-compatibility.md` deals with versions and compatibility.